**Updating only part of an AWS credential in Claude Tag**

Because the credential form for an **AWS SigV4** custom connector in Claude Tag is write-only, changing one value and not the others can pair an access key ID with a secret from a different IAM identity. The remedy is to enter all three values (access key ID, secret access key, and session token) in one update. A mismatched pair is one reason AWS reports that the request it got differs from what Claude Tag's Agent Proxy signed, an error named `SignatureDoesNotMatch`.